**load-supplier-price-list**

load-supplier-price-list belongs to the itinovo CRM plugin in the Claude marketplace. The skill takes a supplier's price list or contract, in the form of a PDF, a spreadsheet or a web page the user opened, and loads it into itinovo as the supplier, with its rates by season, room, board and occupancy. itinovo is a CRM serving travel agencies, tour operators and DMCs.